`check_jti` is a field on a Workload Identity Federation issuer in Claude Platform, and it is enabled by default. It controls the single-use check on assertions, the identity provider JWTs submitted for exchange. While the check is on, an assertion carrying a `jti` claim can be exchanged only once for each issuer, and Anthropic rejects a repeat with the same `jti` as a replay. Assertions that have no `jti` claim fall outside the check.